**Threshold compaction, context editing and preserved thinking**

The Claude API's own server-side threshold compaction and context editing never count as edits under preserved thinking. On models such as Claude Fable 5.1, Opus 5.5 and Sonnet 5.5, the preserved-thinking check matches each `thinking` block's `signature` against the conversation as the client sent it. What those two API features do on the server falls outside that comparison. Client-side compaction is different: the application rewrites earlier turns before sending them, so it counts as an edit and invalidates the thinking blocks after the edit point.